Exiting cleanly requires a Python webhook handler for self-hosted Claude Managed Agents workers (beta) to know which work is still running. An item in progress has cleanup to do: uploading memory files that changed and removing its store directories. The example handler gives it that chance by canceling each unfinished task and then awaiting them all. It finds those tasks in a set that gains one with `inflight.add(task)` and loses it through `task.add_done_callback(inflight.discard)`. The coroutine that consumes this `inflight` set is `shutdown()`:

```python
async def shutdown() -> None:
    for task in inflight:
        task.cancel()
    await asyncio.gather(*inflight, return_exceptions=True)
```